**Migration note: taking a Claude Managed Agents agent from a cloud environment to a self-hosted sandbox**

*Before.* In a cloud environment, the first-class way to give an agent a secret for a non-MCP API or a CLI is a vault `environment_variable` credential. The agent's shell holds an opaque placeholder, and the real secret is substituted at egress. It is the option to check before building anything on the host.

*What changes.* Self-hosted sandboxes do not yet support these credentials, so an agent that relied on one needs another route to the API.

*After.* Declare a custom tool on the agent and let the orchestrator make the authenticated call. The orchestrator is your process that reads the session's server-sent events (SSE) stream. It receives `agent.custom_tool_use`, calls the API with its own credentials, and reports the output as a `user.custom_tool_result` event. In this TypeScript sketch, `ticket_lookup` is a custom tool name you chose and `lookupTicket` is your own function, which uses the host's key:

```ts
const stream = await client.beta.sessions.events.stream(session.id)
// ... send the kickoff user.message here ...
for await (const event of stream) {
  if (event.type === 'agent.custom_tool_use' && event.name === 'ticket_lookup' && event.evaluated_permission === 'allow') {
    const result = await lookupTicket(event.input)
    await client.beta.sessions.events.send(session.id, {
      events: [{
        type: 'user.custom_tool_result',
        custom_tool_use_id: event.id,
        content: [{ type: 'text', text: JSON.stringify(result) }],
      }],
    })
  }
}
```

Two fields of the reply matter. `custom_tool_use_id` takes the `id` of the `agent.custom_tool_use` event being answered, which ties the result to its call. `content` carries the output, here as a text block of JSON. The branch covers only calls evaluated as `allow`, and `ask` and `deny` need separate code.